`header` and `body` are the two booleans of `injection_location`, an optional object on a Claude Managed Agents environment-variable vault credential. They select the parts of an outbound request where the sandbox's placeholder is replaced with the secret. The object sits inside `auth`, as a sibling of `networking`:

```json
{
  "networking": {
    "type": "limited",
    "allowed_hosts": ["api.notion.com"]
  },
  "injection_location": { "header": true, "body": false }
}
```

It is independent of `allowed_hosts`, which scopes the hosts a substituted request can target. One `injection_location` applies across every one of those hosts.